**Q: Which outside systems can the litigation-legal plugin hook into, and do I need all of them?**

The connector step of the `/cold-start-interview` skill in the litigation-legal plugin (GitHub repository anthropics/claude-for-legal) lists these integrations:

- Document management system (DMS): iManage
- Document storage: Google Drive, SharePoint, Box
- Gmail
- scheduled-tasks
- Contract lifecycle management (CLM): Ironclad
- eDiscovery: Everlaw, Relativity, DISCO, Aurora
- Legal research: CourtListener, Descrybe, Trellis
- Outside-counsel recommendations: TopCounsel

You do not need the whole list. Core features work with file access alone. During setup, the skill has Claude check which connectors you have, and it tells users that features needing a missing connector will fall back gracefully instead of failing silently.